**If I update a header-only env var credential with just `{"body": true}`, does header injection get wiped? And must the live session restart?**

No on both counts. In Claude Managed Agents (beta), `injection_location` on an environment variable credential says where in an outbound request the secret is substituted: `header`, `body`, or both. Updates merge field by field, so this update turns on body substitution and leaves `header` as it was:

```json
{"injection_location": {"body": true}}
```

Creation behaves differently: there, a field omitted inside the object defaults to `false`.

A running session picks up the change the way it picks up a rotated secret. Its credentials are re-resolved without a restart, and the new locations govern the session's subsequent outbound requests. An update that would disable both locations returns a 400 error.